**Q: It's called a "credit", so I told accounting to expect money back on past refusals and missed discounts. Did I overpromise?**

Yes. Fallback credit (Claude Platform, beta `fallback-credit-2026-07-01`) lowers the price of cached tokens on a retry at the time that retry is billed, when a refused request is rerun on another model. It returns nothing for earlier charges:

- The refusal itself isn't refunded. Which refusals are billed at all is set by refusals and fallback pricing.
- Server tools that ran before the refusal aren't refunded.
- A retry that was served at the normal price is never credited later.

A retry that the API rejects is a different matter. It isn't billed, so no charge exists that would need reversing.